**Q: My plan is to deploy the new cert and watch whether the tunnel stack stays green. That's a valid test for a Claude Enterprise MCP tunnel, right?**

It isn't. The proxy can't detect a server certificate that the tunnel doesn't trust, so the stack goes on looking healthy while each request fails.

Test before deployment instead, for every server certificate that you issue. The check has two parts. First, confirm that your certificate authority (CA) is active on the tunnel, a step that you can skip only if you added the CA earlier in the same task. Second, use OpenSSL 3 to check the certificate and its key for trust, hostnames and a key match.